Owen distributes coffee beans to local cafés and wants AI to find patterns in his order sheet. The sheet lists café owners, suppliers, email addresses, and invoice amounts. His first idea was to retype a vague summary by hand, which would lose the patterns he cares about.

Claude Academy's AI Fluency for Small Businesses course describes a way to strip identifying details from the document itself:

1. Make a copy of the document and edit the copy.
2. Replace names with placeholders such as "Customer A" or "Vendor X."
3. Remove exact figures if they aren't needed.
4. Delete contact information entirely.

Owen's question is about how often cafés reorder, so he removes the invoice amounts and keeps the dates. Each café becomes a lettered customer, each supplier a lettered vendor, and the email column is deleted. The stripped copy is what he shares with AI.